An administrator of a Claude Enterprise organization may want to clear the installation setting that an organization-owned Plugin carries, either for everyone in the organization or for one RBAC Group. The Claude API handles this with a DELETE request to `/v1/organizations/plugins/{plugin_id}/installation_settings/{target}`, the endpoint named Remove Plugin Installation Setting. It belongs to the Plugins API, which Claude Platform (Claude Console) organizations and organizations with HIPAA readiness enabled cannot use.